**Bulk delete chats in Claude's new layout?**

Forty test chats to clear. Surely I don't have to remove them one by one.

**Answer:** You don't. The new look in Claude, which is in beta on the web and in Claude Desktop for Free, Pro, Max, and Ultra plans, lets you delete several chats at once from Library, the sidebar area that lists chats and artifacts by day. Go to Library > Type > Chats. Then click the filter icon and choose Select to pick the chats you want to delete.